**Questions and answers: changing course in a Claude API message thread**

A message thread (beta, enabled with the `message-threads-2026-08-12` header on Messages API requests) begins with a create request, `"thread": {"type": "create"}`, holding the full conversation. Continue requests then add new messages by naming the previous response `id`.

*Can I switch from `claude-sonnet-5-6` to `claude-opus-5-6` partway through?*
Not inside the same thread. `model` is a fixed field, which means it must equal its create-time value, and a mismatch returns a 400 error with code `thread_fingerprint_mismatch`. Start another thread by sending the whole conversation in a create request that names the new model.

*How do I update the system prompt or add a tool?*
The route is the same. `system` and `tools` are accepted only at creation, so the new values go into a new create request together with the complete conversation.

*Does that affect earlier reasoning?*
It does on a model with preserved thinking. Once `system` or `tools` changes, the conversation's existing `thinking` and `redacted_thinking` blocks are no longer valid, and including them can cause a 400 error reading "bound to a different conversation". Omit them from the new create request. Omit them as well from any later replay, which is the resend of the full conversation when a thread can no longer be continued. The model's answers will not draw on that previous reasoning.

*Can I fix a typo in the user's second message?*
A thread accepts additions only at its end. Edit the message in your own copy of the conversation and submit that version as a create request.

*Can I try two different follow-ups from one response?*
A response `id` may be continued just once, and you should always continue from the newest one. A second branch needs its own thread, opened with a create request.